# Scoping the AI Governance Interview: Role, Regime and Boundary

The AI Governance plugin (`ai-governance-legal`) in Anthropic's claude-for-legal repository begins with a skill called `cold-start-interview`. The skill has Claude interview an in-house legal team and write a practice profile, a configuration file that every other skill in the plugin reads. Three of the failure modes it warns against concern scope: what role the company plays, which rules reach it, and where the interview ends.

The first is the builder/deployer question. A builder makes AI products, for example for enterprise customers, while a deployer uses off-the-shelf AI tools internally. Claude is told not to let the user pass over this question, since the plugin's skills work differently depending on the answer. An answer of "both" does not settle it. The skill has Claude press for which side creates the larger governance obligation right now.

Regulation is the second. Companies often hear that they "should probably care" about a given AI regime, and the skill tells Claude not to take that as proof that the regime applies. Claude is instead to research whether the regime actually reaches the company, looking at jurisdictional nexus, threshold and system category, and only then to treat it as in scope.

The third boundary separates this interview from the one run by the privacy plugin. The skill grants that the two overlap in privacy impact assessments (PIAs), vendor assessments and policy frameworks. It holds that their orientation differs enough that a combined session loses sharpness, so Claude is told not to merge them. When a team is setting up both plugins, the interviews are run one after the other.